**How do I subscribe to Claude Platform on AWS? Do I have to handle the Marketplace subscription myself?**

AWS handles the AWS Marketplace subscription for you during sign-up. In the AWS Console:

1. Go to the **Claude Platform on AWS** service page.
2. Click **Sign up**.
3. Review Anthropic's End User License Agreement, the AWS Privacy Notice, and the AWS Customer Agreement, and select the agreement checkbox.
4. Click **Continue**.

A **Sign-up in progress** banner appears. Don't leave the page: the process takes a few minutes and ends with an automatic redirect. If Anthropic has extended a private offer to your organization, the Console finds it and prompts you to accept it in AWS Marketplace.